**Auditing which instructions reached context in Claude Code**

A developer may want to confirm which instruction files Claude Code really loaded into context, instead of assuming that a given CLAUDE.md or rule file got there. Hooks help with this, since they run deterministic code at defined moments of a session. One hook event is triggered by the loading of a CLAUDE.md or rule file, which suits it to this kind of audit. That event is InstructionsLoaded.